# Troubleshooting: Claude Desktop doesn't apply your bootstrap server's configuration

These entries cover the bootstrap server, the HTTPS endpoint at `bootstrapUrl` from which Claude Desktop fetches each user's configuration as JSON.

**The app stays in the degraded sign-in state.** Look at the status your endpoint returned. A `3xx`, or a non-2xx status other than `401` and `403`, is a fetch error. With no good response yet in this session, the app has nothing to fall back on. If it did receive one earlier in the session, it uses that last good response.

**The endpoint redirects to another URL.** Claude Desktop refuses to follow redirects on this request, so that a same-origin open redirect can't carry off the bearer token. Set `bootstrapUrl` to the address that answers directly.

**The server is slow.** The request gives up after 30 seconds.

**The status is `200`, yet nothing applies.** Inspect the body that reaches the device. An empty body, a JSON array, or an HTML page from a captive portal or load balancer is a parse error, because only a JSON object is accepted. Confirm that no intermediate proxy rewrites the response.

**Your edits don't show up.** A `304` tells the app to re-serve its cached response. Return `200` with the new body to have it parsed and applied.

**Users are asked to sign in again.** On `401` or `403` the app discards the cached token and prompts for sign-in. A `401` during a background refresh is handled differently: the running configuration stays. If that sign-in also serves inference, the app regards the session as ended and asks the user to sign in; if not, it retries at the next check with no prompt.